The customize component of Claude's Commercial Legal plugin provides guided customization of the commercial contracts practice profile, the profile written during the plugin's cold-start interview. With it, a user can change one thing without re-running the whole interview. Risk posture, escalation contacts and playbook positions are among the items that customize can adjust.